Ingrid keeps an internal digest of vendor updates for her company's IT staff. She sorts each item by maturity, by the team it concerns and by the kind of account it affects, and she has a Claude update about data retention to file.

The update is the Claude changelog entry of December 17, 2026, titled "Offer zero data retention with Enterprise Frontier Safeguards to your eligible customers." Anthropic labeled the entry Beta, listed its department as Security and gave its account type as API. Those labels fill Ingrid's three columns directly. The API listing fits the audience, since the entry addresses companies building products on Claude that can offer eligible customers zero data retention (ZDR) with Enterprise Frontier Safeguards (EFS), including automated safety monitoring to help detect sophisticated misuse.